**Q: Zoom recording download keeps failing. I'm guessing I need to send a Bearer token and let my HTTP client follow redirects. Correct?**

Correct on both counts. Under "Recording download fails", the Quick Reference of the `build-zoom-rest-api-app` skill gives the fix as Bearer authentication plus following redirects. That skill is the Zoom REST API reference in the partner-built Zoom plugin in anthropics/knowledge-work-plugins. It points to its Recording Pipeline example, `examples/recording-pipeline.md`, which shows webhook-triggered downloads. If both pieces are in place and the download still fails, the skill's Recordings Reference, `references/recordings.md`, covers file types and download authentication.